**I manage most of my Windows software with winget. Does Claude Code recognize it when it was installed that way?**

It has since version 2.1.2. That Claude Code release, dated January 9, 2026, added support for installations made through Windows Package Manager, the tool known as winget. The support came with two parts. One was automatic detection of a winget installation, so you don't have to identify the install method yourself. The other was update instructions for such installations. To check whether your copy is recent enough to include this support, run the version command and look for 2.1.2 or later:

```
claude --version
```